**Glossary of Agent Skill evaluation terms for Claude Platform administrators**

**Agent Skill.** A directory containing `SKILL.md` and any bundled files, which gives Claude instructions for a workflow.

**Coexistence.** The check on whether adding one Skill makes other Skills worse. A typical failure is a newcomer whose description is so broad that it takes triggers away from Skills already deployed. Two remedies apply: narrow the descriptions, or consolidate the Skills that overlap.

**Instruction following.** The check on whether Claude accurately does what the Skill says. Evidence of failure includes Claude leaving out validation steps or picking the wrong libraries.

**Isolation behavior.** The check on whether a Skill functions correctly by itself. Pointing to files that are absent from the Skill's own directory is a failure here.

**Output quality.** The check on whether results are correct and useful. Reports generated with broken formatting or missing data fail it. When quality is consistently low, the response is to rewrite the instructions or add validation steps.

**Recall accuracy.** How reliably Claude selects the right Skill from those loaded at the same time. Each Skill's name and description occupy the system prompt and compete for attention, so a crowded set can cause Claude to select wrongly or overlook a relevant Skill entirely. This practical limit is separate from the Claude API's fixed maximum of 20 Skills for each request.

**Triggering accuracy.** The check on whether a Skill activates for the queries it is meant for and stays inactive for unrelated ones. A Skill that fires at every mention of a spreadsheet, including when the user only wants to talk about data, fails it. A decline in trigger accuracy calls for updating the Skill's description or instructions.